**Q: I figured Claude only gives a count of failures when it reads a TRES post-sync export, and I'd have to dig out the errors myself. True?**

No. The playbook of the `tres-report-analyzer` skill, in the TRES Finance plugin for Claude Code, tells Claude to list all failed syncs together with their error messages when it analyzes an ERP Post-Sync report (`POST_SYNC_JOURNAL`).

Counts are part of the job as well: the Sync Status column in the `raw_data` tab is broken down into Synced, Failed and Pending. The checklist also has Claude give the date range of the synced entries and verify that total debits equal total credits across all synced entries.